`inference.provider` set to `gateway` breaks risk detection, the self-hosted Claude Managed Agents feature that checks sessions for risky acts, without hiding it. The **Risk detection** page still appears, yet every check fails immediately. Three other setups make the feature unavailable: using your own authorization service, running a server set up for several tenants, and running a server set to reject calls with no workspace.